**Design note: access boundaries of a Claude Tag AWS role connection**

Claude Tag can sign in to an IAM role with a short-lived identity token instead of stored keys. Four boundaries determine how far that access reaches.

*Who can sign in.* Every organization's tokens share one issuer and one audience, so the trust policy's `sub` condition is what restricts the role to yours. The connect dialog keeps **Connect role** disabled until an admin selects **The role's trust policy requires the subject prefix shown above**. That selection is appropriate in two cases only: `sub` is pinned to one or more full subjects under the **Subject prefix**, or it is the prefix plus `*` under `StringLike`.

*Where the credentials live.* Claude issues ordinary calls through `curl`, an AWS SDK, or the AWS CLI, as it would with an AWS SigV4 credential. Agent Proxy adds the signature at the network boundary using the role's temporary credentials, which keeps them out of the sandbox. Some tools, such as Docker with Amazon ECR, don't work through the connection.

*What STS access is left open.* The first verification asks Claude, in a new thread in a channel where the connection applies, to run this command, which needs no permissions on the role and prints 200 on a successful sign-in:

```text
curl -sS -o /tmp/resp.txt -w '%{http_code}' 'https://sts.amazonaws.com/?Action=GetCallerIdentity&Version=2011-06-15'
```

It requires `sts.amazonaws.com` in **Allowed hosts**. Remove that host afterward, because it lets Claude send any STS request signed as the role.

*How access ends.* Clicking **Remove** in the role's **Cloud roles** row and then **Remove role** takes the connection out of its bundle. Claude stops using the role within about a minute in old and new threads alike. Credentials already issued remain valid in AWS until they expire, within 1 hour.